Someone on a houseplant-care app's team pastes a link into the planning doc with the note "Anthropic's instructions for Claude Opus 5.5." A teammate reads the text, finds it interesting, and asks which product those instructions actually belong to before drawing any conclusions for their own watering-advice feature.

The text is a system prompt, the standing instructions given to a model ahead of a conversation. The one Anthropic publishes for Claude Opus 5.5 is the prompt that the model uses on claude.ai and in the Claude apps. Those are the surfaces it is published for, and the note in the planning doc should say so.

It can be read at https://platform.claude.com/docs/en/release-notes/system-prompts/claude-opus-5-5. For advice on writing their own prompts, the team has a different resource, the "Prompting Claude Opus 5.5" guide, which covers behavioral differences and prompting patterns specific to that model.